# Exercise: count the verdict waits in an Inference hooks request

**Problem.** A Claude Enterprise organization uses Inference hooks, so an AI security server must return an allow or deny verdict at each hooked point. A Cowork user asks about tomorrow's schedule. Claude issues two tool calls in a single response to the O365 MCP connector. **Check prompts and tool calls** is at its default, and **Validate tool calls** is on.

(a) Which points are hooked?
(b) How many verdicts do the two tool calls need?
(c) What changes with **Validate tool calls** off?
(d) How long may the server take, and what if it takes longer?

**Solution.**

(a) The arriving prompt, the tool call step and the returning tool result. The flow pauses for a verdict at each. Claude's response back to Cowork is not hooked today.

(b) One. A single verdict applies to all tool calls within a response.

(c) The tool call step drops out, while the prompt and the tool result remain hooked. The `tool_call` event depends on two settings: **Validate tool calls**, and **Check prompts and tool calls**, which is on by default and which the `prompt` event needs as well.

(d) For the prompt, Anthropic sends the conversation transcript in an HTTPS `POST` to the configured endpoint, and the reply is due inside the organization's verdict timeout, 5 seconds by default. A late reply is treated like an error or an unreachable server: the failure handling setting either blocks the request or passes it without inspection. If failures attributable to the server are sustained, a circuit breaker trips. Anthropic then ceases contact and every request gets that setting. An automatic reset is possible when the server returns verdicts again.